**Server processing time and API version missing from my comparison sheet**

*I'm chatting with GPT and Claude models from the same OpenAI client, and my spreadsheet has columns fed by `openai-processing-ms` and `openai-version`. Claude's rows are blank. Do I need to turn on a setting?*

No setting applies here. Anthropic's OpenAI SDK compatibility layer does not return `openai-processing-ms` or `openai-version`, so code running against the Claude API can't depend on either one. Make those two columns optional for Claude rows, and guard any lookup that would fail on a missing header. Other OpenAI headers do come through, including `retry-after` and `x-request-id`, which carries the Claude API request ID.